**Sent `thinking: {"type": "disabled"}` to Claude Sonnet 5.5, got a 400. How do I stop it from thinking before it answers?**

Claude Sonnet 5.5 (`claude-sonnet-5-5`) rejects the `disabled` type with a 400 error. Use the `between_tools` type instead. It turns off up-front thinking, which is the thinking that comes ahead of the response. In the Python SDK:

```python
import anthropic

response = anthropic.Anthropic().messages.create(
    model="claude-sonnet-5-5",
    max_tokens=1024,
    thinking={"type": "between_tools"},
    output_config={"effort": "medium"},
    messages=[{"role": "user", "content": "Hello, Claude"}],
)
```

Two conditions apply. The `effort` level, which is set in `output_config`, must be `high` or below, meaning `low`, `medium`, or `high`. Also, `between_tools` takes no other field, so `type` is the only key in the `thinking` object. Removing `thinking` entirely won't help, because Claude Sonnet 5.5 then uses adaptive thinking.